**Re-fetching unchanged tool lists in every session**

Most Model Context Protocol (MCP) servers have a tool set that is fixed when they are built. Even so, clients working under session-based MCP needed to request the lists again whenever a new session began. Because results were allowed to depend on the session, an earlier answer carried no guarantee in a later one, and safety required treating each list endpoint as possibly session-scoped. SEP-2567, created on 2026-03-11, describes this caching obstacle using the endpoint `tools/list`.